**Troubleshooting: Claude Code isn't following project instructions**

*Symptom: nothing in `CLAUDE.md` seems to have any effect.*
Confirm that the file loaded at all. With Remote Control off, start a new session and run `/context all`, then look for `CLAUDE.md` under **Memory files**.

*Symptom: instructions from `AGENTS.md` stopped applying.*
Claude Code reads an existing `AGENTS.md` only until the repo gains a `CLAUDE.md` or a `CLAUDE.local.md`. If someone added either one, import `AGENTS.md` into that new file so Claude reads both.

*Symptom: one particular line keeps being ignored.*
Writing IMPORTANT in front of it probably won't help. There are two likely causes. The file may have grown so long that the line gets lost, in which case trim it: `/doctor` suggests cuts for anything Claude can already work out from the code. Alternatively, the line is a rule that can't have exceptions, and it belongs in a hook, an instruction that Claude Code applies itself instead of leaving it to the model.

*Symptom: the instructions seem stale or inconsistent.*
Run `/doctor prompt-audit`, which flags instructions that contradict each other, refer to files that no longer exist, or were written for older models. If the file began as `/init` output generated from the codebase, expect most of the cleanup to be deleting lines.

*Symptom: the typecheck command is listed, yet nothing enforces it.*
A line such as `Typecheck: pnpm tsc --noEmit` in `CLAUDE.md` gives Claude the command so that it can check its own work along the way. For Claude Code to run the typecheck itself and send Claude back to work on a failure, configure a `Stop` hook.